Rosa runs operations at a furniture importer. She is adapting one of Anthropic's open-source work plugins for her team and wants to know how its links to outside tools get found and switched on.

The guidance is `mcp-servers.md`, a reference file of the cowork-plugin-customizer skill. That skill belongs to the cowork-plugin-management plugin in Anthropic's GitHub repository anthropics/knowledge-work-plugins. The file explains how to find and connect MCP servers, the connectors a plugin uses to reach tools and data, during plugin customization.

It describes two tools for the job. `search_mcp_registry` searches the MCP directory for available connectors. `suggest_connectors` displays Connect buttons so that users can install or connect them. For Rosa, the first tool answers which connectors exist, and the second gives her a button to connect the one she needs.